**Tightening client authentication without breaking customer sign-ins**

Dana maintains the authorization server for a design-review connector and plans to add `private_key_jwt` to `token_endpoint_auth_methods_supported`. Several customers have employees connected automatically through their own identity providers.

Those customers use Enterprise Managed Auth, offered on Claude Team and Enterprise plans, with identity provider-issued assertions. In that kind of signed JWT, the customer's identity provider sets the `client_id` claim, and it must match the client ID that Claude presents to Dana's server. Adding or removing `private_key_jwt` can change that ID. If she uses Claude's Client ID Metadata Document and lists `private_key_jwt`, Claude presents `https://claude.ai/oauth/mcp-oauth-client-metadata/confidential_client`. A changed ID can stop these sign-ins until administrators update the value.

Dana therefore tells administrators before she makes the change, and she names the expected client ID in her setup documentation.